The head of platform engineering at a logistics company has been asked to roll out an AI coding tool to 200 developers, and her first question is whether it must come through the company's existing cloud account. With Claude Code, she has two routes. She can deploy through Anthropic directly, using Claude for Teams, Claude for Enterprise or the Anthropic Console. She can also deploy through a cloud provider such as Amazon Bedrock, Claude Platform on AWS, Google Cloud's Agent Platform (formerly Vertex AI) or Microsoft Foundry.

This choice settles where model inference runs, meaning where the model processes requests. It does not settle where Claude Code cloud sessions run. If she also wants those cloud sessions to run on compute that her company operates, that is a separate setup, handled by self-hosted environments.